The same GitHub token is written two ways in the PHP SDK for Claude Managed Agents (beta). As a key in a `resources` array it uses underscores, and as a named method argument it uses camelCase. Vault calls follow this rule too, with array keys `mcp_server_url` and `refresh_token` inside `auth` but arguments `vaultID` and `displayName`. For the token, the two spellings are `authorization_token` and `authorizationToken`.

```php
$repo = [
    'type' => 'github_repository',
    'url' => 'https://github.com/org/repo',
    'mount_path' => '/workspace/repo',
    'authorization_token' => 'ghp_your_github_token',
];

$client->beta->sessions->resources->update(
    $repoResourceId,
    sessionID: $session->id,
    authorizationToken: 'ghp_your_new_github_token',
);
```